Renewal of the proxy's server certificate may be handled by the setup component of your Claude Enterprise MCP tunnel stack, but that covers a different certificate from the certificate authority (CA). Whichever option the install uses (setup token, your own CA or your own server certificate), you are the one who puts a new CA in place in time. Track its expiry date so that you know the deadline for replacing the CA.